**My app parses Claude's thinking output fine so far. Is there a case I'm likely missing, and how would I trigger it on purpose?**

The case to cover is redacted content. An application that handles Claude's extended thinking on Amazon Bedrock should be tested against two scenarios: normal reasoning content, where the thinking is readable, and redacted content, where safety systems have flagged the thinking and the response carries an encrypted `redactedContent` field instead.

You don't have to wait for redaction to happen naturally. A special test string exists that forces Claude to return redacted content, and it is meant for this purpose: confirming that your code handles both forms properly.